**What `claude` shows at startup once the gateway configuration arrives**

Running `claude` on a developer machine is a checkpoint for an LLM gateway rollout. When the configuration has reached the machine, Claude Code starts a session and the login screen doesn't appear. Company sign-in, where developers use their company accounts instead of a gateway key (Claude Code v2.1.347 or later), is the exception. Those developers see the **Sign in to your organization's gateway** screen, either during first-run setup or when they run `/login`.